**Plotting reference and mapped query cells in one UMAP**

To see mapped query cells alongside a reference, store `get_latent_representation()` from the reference model and from the query model in each object's `obsm["X_scVI"]`. Set `obs["source"]` to "reference" or "query", join the objects into `adata_combined` with `sc.concat`, and plot three panels:

```python
sc.pp.neighbors(adata_combined, use_rep="X_scVI")
sc.tl.umap(adata_combined)

import matplotlib.pyplot as plt
fig, axes = plt.subplots(1, 3, figsize=(15, 4))
sc.pl.umap(adata_combined, color="source", ax=axes[0], show=False, title="Source")
sc.pl.umap(adata_combined, color="cell_type", ax=axes[1], show=False, title="Cell Type")
sc.pl.umap(adata_combined, color="batch", ax=axes[2], show=False, title="Batch")
```

The scvi-tools skill of Anthropic's bio-research plugin presents this under "Joint Visualization" in its guide to scArches (single-cell architecture surgery).